**Fetching a session's threads from a shell with an Anthropic API key**

With an API key in `ANTHROPIC_API_KEY` and a Managed Agents session ID in `SESSION_ID`, a single curl command retrieves that session's threads from the Claude API:

```bash
curl https://api.anthropic.com/v1/sessions/$SESSION_ID/threads \
    -H 'anthropic-version: 2026-10-21' \
    -H 'anthropic-beta: managed-agents-2026-04-01' \
    -H "Authorization: Bearer $ANTHROPIC_API_KEY"
```

The key travels after the word `Bearer`, and the beta header names `managed-agents-2026-04-01`. This `GET` request is the beta endpoint List Session Threads.